"Resizes product photos" is the whole description of a folder that a freelancer delivered for a pottery marketplace's Claude-based listing assistant. Inside are `resize.py` and `setup.sh`. The lead developer skims the description and is ready to merge.

The folder is an Agent Skill, and the two files put it in the High concern tier for code execution. Scripts in a Skill directory, matching `*.py`, `*.sh` or `*.js`, run with full environment access. A description says what the author claims, and it doesn't establish what the scripts do.

The enterprise review checklist handles this with a test. Before deployment, the developer runs both scripts in a sandboxed environment, checks that their behavior matches the Skill's stated purpose, and confirms that the outputs align with its description. If `setup.sh` does anything unrelated to resizing photos, that mismatch is a review finding.